A rejected request that never reaches the model, plus an entry in the organization's Activity Feed, is the outcome when a Claude Enterprise organization's AI security server answers `deny`. If the server has no objection, it sends this small JSON object and inference continues as usual:

```json
{"action": "allow"}
```

Either answer, returned by that HTTPS service before inference runs on a governed request, is what Inference hooks call a verdict.